The `cerebrium` skill is one of two components in the Cerebrium Skills plugin from the Claude marketplace. Its description says, "Use for any Cerebrium task", and then gives examples: deploying Python code to serverless GPU or CPU, writing or fixing `cerebrium.toml`, choosing hardware and regions, and calling deployed endpoints, among them REST, streaming and WebSocket endpoints.